The Followrabbit plugin, found in the Claude plugin marketplace, performs two tasks for GCP infrastructure. It reviews changes to assess their cost impact, and it auto-applies savings recommendations. For both tasks the plugin uses the followrabbit CLI, a command-line interface. The marketplace listing states it this way: "Review changes for cost impact and auto-apply savings recommendations using the followrabbit CLI."